**"Get user's recordings" and "Get call recordings" sound like the same thing in Zoom Phone. Do they differ in scope?**

They do, in both the name and the available forms. According to the granular OAuth scopes reference in the Zoom plugin for Claude (anthropics/knowledge-work-plugins), "Get user's recordings" uses `phone:read:list_recordings`, listed unsuffixed as well as `phone:read:list_recordings:admin` and `phone:read:list_recordings:master`. "Get call recordings" uses `phone:read:list_call_recordings`, with the word `call` in the resource name, and it appears only as `phone:read:list_call_recordings:admin` and `phone:read:list_call_recordings:master`. That makes "Get call recordings" the single endpoint in the Zoom Phone Recordings group that has no unsuffixed scope listed.